**Adding a workspace check to an organization-pinned Terraform block**

Checking the organization alone may be too coarse for a team whose configuration belongs to one particular workspace. The Anthropic Terraform provider offers a second, optional check on the Claude API. Copy the workspace's ID from the Workspaces page of the Claude Console and put it on its own line next to the organization ID:

```hcl
provider "anthropic" {
  organization_id = "00000000-0000-0000-0000-000000000000"
  workspace_id    = "wrkspc_00000000000000000000000"
}
```

That second line is the `workspace_id` argument.